A newly hired music theory lecturer, Henrik, has barely used AI tools and has never studied any method for working with them. A colleague sent him a link to a course for teachers, and he wonders whether to start there or whether something should come first.

The link leads to "AI Fluency for educators" on Claude Academy. That course does touch on the foundational AI Fluency concepts, but only lightly. For deeper understanding, participants should complete the earlier course, "AI Fluency: Framework & Foundations," before beginning the educator-focused curriculum. Since Henrik is new to the ideas and wants more than a brief treatment, his order is clear: finish "AI Fluency: Framework & Foundations" first, then move on to "AI Fluency for educators" to apply the framework to his own teaching.